**Q: Slack or Teams? Which one does the Customer Support plugin in anthropics/knowledge-work-plugins include for messaging?**

Slack. The Customer Support plugin's chat category has Slack as its included server, and Microsoft Teams is the one other option listed. Inside the plugin's files, the category appears as `~~chat`, a placeholder that stands for whichever chat tool the user connects. The plugin's `CONNECTORS.md` describes plugins as tool-agnostic: workflows are written around categories such as chat rather than specific products, and any MCP server in a category works. For one support team `~~chat` can therefore mean Slack, and for another it can mean Microsoft Teams.